Before approving the upload of her company's brand files to claude.ai/design, creative director Noor asks a practical question: what will come back, and what should her team check?

Standalone Claude Design generates a design system for the organization once the assets are uploaded. This is a reusable description of the brand's look, and it typically has four parts:

- **Color palette:** primary, secondary, and accent colors extracted from the assets.
- **Typography:** font families, sizes, and weights.
- **Components:** buttons, cards, navigation elements, and other reusable UI patterns.
- **Layout patterns:** spacing, grid systems, and page structures.

Noor can use those four headings as a review checklist, comparing the accent colors with her palette and the font weights with her specs, for example. The list describes what a generated system typically includes. Creating a test project then shows whether Claude's output matches the brand.